**Design note: automating Claude Code marketplace refreshes**

*Goal.* A scheduled job keeps a team's Claude Code plugin marketplace, the source its plugins are installed from, current with a release branch.

*Interface.* The job calls the shell command `claude plugin marketplace` and avoids the session command `/plugin`. That command, with its aliases `/plugins` and `/marketplace`, opens a panel on the **Discover** tab in an interactive terminal session. Sent through `claude -p`, it only gets a reply that `/plugin` isn't available in this environment, so it cannot drive automation.

*Tracking a branch.* The marketplace is added with a `ref`, meaning a branch or tag named after the repository:

```bash
claude plugin marketplace add your-org/your-marketplace#stable
claude plugin marketplace update your-marketplace --json
```

An update moves a marketplace added this way to the newest commit of `stable`. It does not switch to the repository's default branch, so work merged there reaches the team only once it lands on the chosen ref. The same rule holds when the ref is a tag.

*Reading results.* The job parses the last line of stdout, where `--json` writes one JSON object stating whether the command succeeded along with its message. Both `update` and `remove` support the flag from Claude Code v2.1.287, so that is the minimum version for the machine running the job.

*Constraint.* An `update` with no marketplace name refuses `--json` and exits with code `1`. If more marketplaces join the job, it must issue one named `update` per marketplace to keep machine-readable output.